`/bin/sh`, `stat` and `readlink` must be available to SSH users on every Linux host where Claude Desktop's remote server and Claude Code are preinstalled for SSH remote sessions. Users have to be able to run `stat` and `readlink` from `/usr/bin` or `/bin`. That `stat` must also accept the `-c` option, as the one in GNU coreutils does.